**Code review: a TypeScript service behind a token-attaching proxy**

The change under review moves a service to Claude Models on Google Cloud (Anthropic managed), the Claude API reached through a Google Cloud project. According to the author's description, outbound requests pass through a proxy that attaches the Google access token. The TypeScript SDK client is created with both `skipAuth` and `bearerTokenProvider`, and the deployment still exports `ANTHROPIC_API_KEY` and `ANTHROPIC_BASE_URL`.

**Comment 1: choose one authentication path.** `skipAuth` exists for this proxy arrangement, and it makes the client send no `Authorization` header. It can't be combined with the credential options, so `bearerTokenProvider` has to go if the proxy does the work. Passing a Google credentials object as `googleAuth` would conflict in the same way.

**Comment 2: confirm what the proxy sends.** Each request must still reach Google Cloud with an `Authorization: Bearer` header holding a Google OAuth 2.0 access token, scoped to `https://www.googleapis.com/auth/cloud-platform`.

**Comment 3: if you drop the proxy and keep the provider, add a cache.** `bearerTokenProvider` returns an access token, and the client asks it for one on every single request. Storing and refreshing that token is the service's responsibility.

**Comment 4: the old variables do nothing for this client.** It ignores `ANTHROPIC_API_KEY`, `ANTHROPIC_BASE_URL`, and `ANTHROPIC_AUTH_TOKEN`. The base URL variable it does read is `ANTHROPIC_GOOGLE_CLOUD_BASE_URL`. There is no replacement key to request either, since this offering doesn't use API keys and the Claude Console can't create them for the Anthropic organization produced by setup.